**Q: I came across something called Belvo MCP while browsing Claude's marketplace. What is it for?**

Belvo MCP is a connector, an add-on that gives Claude access to outside data, listed in the Claude marketplace at claude.com/marketplace/plugins/belvo. Once you add it, Claude can use your own financial information when you ask about your money. Belvo's listing invites you to ask Claude about your own financial life and get answers grounded in your real data. The connector's tagline is "Understand your finances on your own terms." Its coverage is regional: bank accounts and INSS records in Brazil, and SAT and IMSS records in Mexico.